**Our pilot channel for Claude Tag is created. What should I configure before my team starts using it?**

Handle access and instructions on day one. For access, keep elevated credentials on private-channel scopes. For instructions, tell Claude Tag (Claude working in your Slack channels) four things: the tone to use, its scope, what routes to a human, and what it must never touch. For example:

```
Keep answers short and cite the dashboard you used. Only take on reporting questions for this team. Route anything about customer contracts to a human. Never touch production configs.
```

Then decide how talkative it should be. If it should stay quiet unless someone tags it, set `How Claude participates` to `Only when @-mentioned` for that channel.